The head of commercial legal wants a routine check every Monday, but she also has two occasional needs: looking at everything tied to one supplier before a meeting, and checking a freshly signed deal for departures from the playbook. She asks her automation engineer whether these require separate builds.

The engineer points to the Renewal Watcher template in anthropics/claude-for-legal, which ships a file named `steering-examples.json`. It holds three example steering events, the messages that tell the managed agent what kind of run to perform. The first drives the default Monday-morning sweep. The other two cover ad-hoc runs scoped to a counterparty and post-signature deviation checks. Her three requests line up with those three examples, so the engineer can start from the first for the weekly run and from the other two for the supplier meeting and the newly signed deal.